**How long a Claude apps gateway keeps audit and spend rows**

*I figured the Claude apps gateway kept spend history forever in Postgres. Does anything get cleaned up?*

Yes, old rows are swept, and two fields in the `admin` block of `gateway.yaml` set the cutoffs. `audit_retention_days` covers the `admin_audit` rows and defaults to `365`. `spend_retention_months` covers the `spend` counter rows and defaults to `13`. Written out, the defaults look like this:

```yaml
admin:
  audit_retention_days: 365
  spend_retention_months: 13
```

Thirteen months is deliberate: it holds a full year plus the current partial month, which supports year-over-year reporting. Both fields are optional. Watch the units, since audit retention is counted in days and spend retention in months.